A self-publishing service lets small presses draft blurbs and chapter summaries with Claude, and all of that traffic runs through the service's one Anthropic organization. The lead developer has considered opening a separate organization for each press, so that trouble with one press stays with that press.

User profiles on the Claude API address this directly. They are meant for code that serves end customers: a platform, a gateway, or resold API access. The service registers each press once through the `/v1/user_profiles` endpoints and then attributes that press's requests to the resulting profile by sending its ID in the `anthropic-user-profile-id` header. A safety enforcement action can then apply to that press instead of the whole organization.

Coverage depends on the ID being sent. A request that carries no profile isn't attributed to any customer, so every code path that works for a press has to include it.